Haiku 5.5 at medium and high effort was the cheapest but slowest model in the Claude latency optimization cookbook's test (November 2, 2026). It cost about $0.002 to $0.003 per task, while its p50 (median) task times ran from 7.0 to 9.7 seconds and its p90 times from 22.8 to 33.1 seconds. Sonnet 5.5 finished the same tasks with a p50 of 3.5 to 5.4 seconds. On this eval, the smaller Claude model was not faster end to end, and the timings may vary with service conditions.